**Q: The configs-targeting skill just does percentage splits, right?**

Percentage rollouts are only one of its options. In the LaunchDarkly plugin for Claude, configs-targeting configures config targeting rules, which control which variations of a config serve to different users. Its description names four capabilities: percentage rollouts, attribute-based rules, segment targeting, and guarded rollouts. So besides serving a variation to a share of users, you can have Claude set rules based on attributes, target a segment, or enable a guarded rollout. The direct invocation is `/launchdarkly:configs-targeting`.